Renaming one database column should be quick, but an internal coding agent at a ticketing company hands the job to four helper agents. The agent runs on Claude Fable 5.2, and the engineer on call has already opened the helper tool's description to rewrite it.

Another check comes earlier. When Claude Fable 5.2 starts more subagents (helper agents) than a task needs, the first things to review are lines that tell it to delegate. Those lines can sit in the system prompt, in skills, or in agent files. The engineer should read all three and remove delegation lines that are no longer needed, then test again before touching the subagent tool's description.

Edits to the system prompt or tools apply to new conversations only. Resuming a stored conversation after changing `system` or `tools` can fail with a 400 error.